Whether a project is open to every member of an organization or limited to its creator and specified collaborators is reported by one boolean in the Claude Compliance API. Limited access shows as true, and organization-wide visibility shows as false. A coordinated project, one whose `is_coordinated` flag is true because its conversations are remote sessions, always shows true. The field in the project details that carries this setting is `is_private`.